Not every detail of a delegated task has to be written down, because Claude can make good calls on the gaps once it understands the intent. The requester supplies that intent by explaining the purpose of the work, describing a good result, and naming its destination. Steps and constraints are included where the requester cares about them and left out elsewhere. This pattern of stating the goal first, then the process that matters, is how to open a request to Claude Tag in a workspace channel.